Handing out papers, regrouping students and collecting work all take time, and that time is counted within the lesson phase that causes it, not held back as a hidden buffer. Added together, the phase minutes equal the stated period exactly, paced for what real students of that grade can manage. The timing rule comes from the document integrity requirements of `k12-lesson-plan-creation`, a skill included with Claude for Teachers.